An analytics lead asks IT to add a model to his team's choices and give Claude a shared project directory to write in, ideally before an afternoon deadline. The company runs Claude Desktop 3P on its own inference provider and keeps the settings in the Enterprise Admin Console, which Anthropic hosts.

If the team's laptops run Claude Desktop 20.12914.0 or later, nobody has to restart. In those versions, three console changes apply without a relaunch: a change to the model list, turning off Design or Slides, and adding a workspace folder that Claude can write in.

The administrator should check whether anything else is pending. If another change needs a relaunch, the changed model list and the added folder wait for that relaunch instead of arriving in the running app.